**Q: From what I remember, the industry-structure check in Anthropic's initiating-coverage skill includes regulation along with things like entry barriers. Is that correct?**

Yes. Under "Understand industry structure," the last part of Step 5 in Task 1 (Company Research), the initiating-coverage skill from Anthropic's financial-services repository has Claude assess five points. These are whether the industry is fragmented or consolidated, the barriers to entry, supplier and buyer power, the threat of substitutes, and the regulatory environment. Regulation appears on the same list as the competitive factors, so it is part of describing how the industry is structured.